Storage ownership is mandatory and key ownership is a choice when you set up the Enterprise Frontier Safeguards beta on Claude Platform on AWS. You have to supply the bucket yourself. For encryption, think about whether you can accept a step with no way back and the loss of some features, since both come with attaching your own key, called a customer-managed key. If you attach nothing, the workspace is encrypted with an Anthropic-managed key.